Thirty seconds is usually enough for a pause to complete on a self-hosted Claude Managed Agents server. The agent returned by the pause request isn't there yet: its `status.type` is `pausing`, and you retrieve the agent again until the value turns to `paused`. The same `status` object also answers how the pause came about, who set it and at what time. Those details are the `type` (`manual`), `paused_by` and `paused_at` fields of `paused_reason`:

```json
"paused_reason": {
  "type": "manual",
  "paused_by": { "type": "api_actor", "api_key_id": "server" },
  "paused_at": "2026-11-30T19:47:31.371070Z"
}
```